Pro subscribers and people on standard Team seats who no longer find Fable 5 included in their Claude plan have two ways to keep it: pay with usage credits, which cover usage beyond the plan, or upgrade to Max or Ultra. The earlier inclusion came from an offer that closed on July 19, 2026 at 11:59:59 PM PT and had let up to 50% of the weekly limit go to that model at no extra cost. That offer was the Claude Fable 5 promotion, which never extended to Fable 5.2 or Fable 5.1.